**Q: I opened Command Prompt on Windows, pasted the Claude Code install command, and got `curl: (23) client returned ERROR on write`. My prompt says `C:\Windows\System32`, if that matters.**

It likely does. The Windows CMD install command saves `install.cmd` in the current folder, and you may not have permission to write to a location such as `C:\Windows\System32` or `C:\`. The message `curl: (23) Failure writing output to destination` points to the same problem with this command.

Switch to your home folder:

```batch
cd /d "%USERPROFILE%"
```

Then run the install command again. This diagnosis applies when no `Failed to ...` line follows the curl error. A line such as `Failed to download binary` means the install script itself stopped while fetching from `downloads.claude.ai`, which is a separate problem to diagnose.